Suppose that Anthropic's managed programmatic tool calling on the Claude API doesn't suit a project, yet the team still wants Claude to call tools from code. If the smallest implementation is the goal and arbitrary code can run safely in the application, the code that Claude writes can be run locally by the application itself. That choice is client-side direct execution.